*My company is about to let AI agents act on their own across our internal systems. Has anything been published on claude.com about securing that kind of rollout?*

Yes. "Zero Trust for AI Agents" is a guide on claude.com, and it describes itself as "A security framework for deploying autonomous AI agents in the enterprise." Its subject is the situation in the question: agents that operate autonomously inside a large organization, and the security structure to put around their deployment. The guide approaches this through Zero Trust, applying that security approach to agentic deployments, meaning deployments built around AI agents. It is a long document, listed on the site as a 69-minute read.